**Q: Our SAML identity provider is rotating its signing certificate next week. Does Claude for Government pick up the new one automatically?**

It does not. Claude for Government knows your SAML provider only through the metadata XML that a tenant administrator pasted in, and it never retrieves that document from a URL, so a certificate rotation calls for a manual update. When the provider rotates its signing certificate, do three things:

1. Download the new metadata XML from the identity provider.
2. Paste it into the **IdP metadata XML** field in the SAML section of the Identity and access page.
3. Click **Update**.

A saved single sign-on configuration applies immediately to everyone, you included, so select **Test sign-in** afterward to check the connection with your own account.